**Why Stop doesn't end pull request following**

Lena, a mobile developer, pressed **Stop** in a Cowork project thread and assumed Claude was finished with her pull request. Later she wrote in that thread, and Claude took up a reviewer's comment.

Her organization deploys Claude Desktop with its own model provider, with the project coordinator on and the GitHub connector set up, so threads follow the pull requests that they opened. A followed pull request stays followed until she asks Claude to stop, so she needs to say that in words.

**Stop** in a thread only holds the news until she or the project's chat writes in that thread again. **Stop** in the project's chat does the same for each thread that began with a message of hers. After she deletes a message in a thread, news waits until she writes a message there herself.